A strategy manager at a lender has funding for one pilot of software that carries out tasks on its own. Before choosing a project, she asks what other firms most often want such systems for, and how many are looking at them at all.

Anthropic's guide "Claude for the financial industry" quotes a 2026 NVIDIA survey on this point. Agentic AI, in the guide's definition, means systems that act on the work and do more than answer questions about it. NVIDIA found that 42% of financial services firms were using or assessing agentic AI. More than half of those firms, 56%, cited knowledge management and retrieval as their top overall use cases for AI agents.

In her proposal, the 56% should be described as a share of the firms using or assessing agentic AI, and the 42% as including firms that were still at the assessment stage.